**Review checklist: balance and depth in a Clinical Trial Forecast draft**

This checklist applies the style guide of the Clinical Trial Forecast skill, from Anthropic's anthropics/life-sciences repository, to a drafted report. The forecast trial is the registered trial whose probability of success the skill estimates.

**The central argument**

- The Summary, the narrative and the appendix all centre on how the forecast trial's effect is derived from the earlier data.
- The evidence and the alternatives considered are laid out in full, and so is the estimate's sensitivity to each step.

**The steps of the derivation, each present where it applies**

- The draft gives the phase 2 delta as observed, with its sampling error.
- It applies the selection (winner's-curse) correction.
- It covers phase 2 to phase 3 retention or attenuation, calibrated on precedent pairs.
- It states the design-change penalties.
- It translates the effect to a second co-primary endpoint.
- It treats the reference arm when the comparison is head-to-head.

**Topics held to one sentence or one table line**

- Powering at the expected effect is this brief when conditional power is about 0.99.
- Monte Carlo error, the two-seed check and implementation housekeeping are equally brief.
- None of these has its own subsection unless it actually moves the estimate.

**The Summary's "What drives it" bullets**

- Each bullet runs to 2–4 full sentences.
- Each says what the quantity is, names the trials and numbers that pin it, and gives the range that shows its effect on the answer.
- No bullet uses a compressed clause, a parenthetical stack of numbers or a " — " chain.
- Condensing has not shortened the text by reducing sentences to fragments.